A finance operations lead lets Claude call the company's billing API from a Slack channel. After a month she sees that the team only asks about invoices, and she wants to narrow what Claude can reach on that API.

For an authorization server connection in Claude Tag's federated agent access, the control is **Path prefixes** in the **Edit connection** dialog. It limits the connection to paths that start with one of the listed prefixes, so `/api/invoices` confines requests to paths beginning with that text.

Two limits apply. When the connection has **Allowed API paths** listed, which are needed when an allowed host covers the token endpoint's host, a prefix can't allow a path outside them. Adding `/admin` as a prefix doesn't open a route that the list excludes. Also, `*` matches only a literal `*`, so `/api/*/invoices` doesn't act as a pattern.